**Q: Has anyone actually seen Claude Fable 5 build something substantial in one go, or is that hype?**

Early testers did report it. They described single-pass implementations of systems that had previously taken days of iteration. This is the evidence given for one of Claude Fable 5's improvements over Claude Opus 4.8: first-shot correctness, or getting the result right on the initial attempt.

Note the condition attached. The improvement concerns complex problems that are well specified, and the reports come from early testers describing their own results. Also allow time for that single pass: at higher effort settings, a hard request to Claude Fable 5 can run for many minutes, especially when it involves gathering context, building, and self-verifying.